Splitting Claude Tag spend by Slack user is not the only breakdown that the Analytics API offers to Claude Enterprise organizations. The same beta endpoint, `/v1/organizations/analytics/cost`, can also organize the spend by Slack channel or by Claude Tag category. Where a per-person report groups by `claude_tag_user_id`, these other reports group by `slack_channel_id` or `claude_tag_category`.